How will Anthropic check signatures on tokens that a ski resort's booking system issues itself? The developer of the resort's lift-status assistant has SPIFFE workload identities in place and needs to hand over the public signing keys somehow, and isn't sure the team will host another public web service.

Workload Identity Federation (WIF) for the Claude API offers two modes for a SPIFFE federation issuer. In `discovery` mode, Anthropic reads an OIDC discovery document at a public HTTPS URL, and that URL has to meet Anthropic's constraints on URL fields. In `inline` mode, the developer exports the JSON Web Key Set (JWKS), the set of keys that sign the tokens, and registers it with Anthropic directly.

If the resort can run a publicly reachable HTTPS discovery endpoint, `discovery` fits. If it can't, exporting the JWKS for `inline` registration is the alternative.